Before an agent's tool call goes ahead, a team may want a person to approve it. Claude Managed Agents can make a call wait for your approval, and it can also simply allow a call or have the server check it. The choice applies whether the tool is built in, comes from an MCP server or is a custom tool. The settings that make this choice are called permission policies.